Reviewing how data may be used when calling Claude on Microsoft Foundry involves documents from both Microsoft and Anthropic. Microsoft's terms apply to your use of Foundry. On Anthropic's side, check first whether you negotiated an agreement that covers Foundry, since you would consult that agreement instead of the standard documents. Without one, look to the Data Processing Addendum (https://www.anthropic.com/legal/data-processing-addendum) and the Commercial Terms of Service (https://www.anthropic.com/legal/commercial-terms).